First block versus last block is the mismatch to watch when structured outputs meet server tools on the Claude API. With a server tool like web search, the schema-following JSON belongs to the last `text` block. The Python and TypeScript SDK parse helpers, for example TypeScript's `client.messages.parse()`, look at the first one, and may pick up what Claude wrote around the tool call. Those requests should bypass the helpers and go through `client.messages.create()`.